On a scheduled serverless function, nothing survives between runs unless it is stored. A developer at a grocery cooperative wants each run of a claude.ai chat export to continue where the previous one stopped, and wonders what to store.

One cursor value is enough. The Compliance API chat list for Claude Enterprise sorts ascending by the `order_by` field, oldest first, and breaks ties by `id`. Passing a response's `last_id` as `after_id` moves toward newer chats. With `order_by=updated_at`, persisting the final page's `last_id` and resuming from it makes the export incremental.

```bash
curl --fail-with-body -sS -G \
  "https://api.anthropic.com/v1/compliance/apps/chats" \
  -H "x-api-key: $ANTHROPIC_COMPLIANCE_ACCESS_KEY" \
  -H "anthropic-version: 2026-10-21" \
  --data-urlencode "order_by=updated_at" \
  --data-urlencode "after_id=$SAVED_LAST_ID"
```

The cursor is opaque and bound to its sort key, so reusing it under `order_by=created_at` returns a 400 error.